A SPIRE registration entry for the calling workload is one of three SPIRE-side requirements for federating with Anthropic when the OIDC Discovery Provider is already running. The second is a way for that workload to fetch a JWT-SVID (its signed identity token) with the Anthropic audience, `https://api.anthropic.com`. The third is a SPIRE Server `jwt_issuer` that matches the discovery URL. Together they prepare SPIRE for Workload Identity Federation with the Claude API.